**What does `retries_exhausted` actually tell me?**

*I figured that if this idle shows up after a run's end event, the agent must already have handled the run's result. This is Claude Managed Agents (beta) with dynamic workflows.*

That inference doesn't hold. A `session.status_idle` with `stop_reason` `retries_exhausted` means the agent gave up on an error, and that is all it means. After a workflow run ends, the server sends the agent an ending notice, which isn't an event on any stream. The `retries_exhausted` idle can come before the agent read that notice or after it, and the idle itself doesn't indicate which.

Because of that ambiguity, never count this idle as the work being done, even when no run is open.